Six people on a marketing team have asked for the same connector from the connector directory, and the IT administrator, Priya, wants one scripted action that turns it on and answers all of them.

The Approve Connector Request endpoint of the Claude Admin API does both jobs. A Connector Request gathers the requests that members made for one directory connector. Approving it enables that connector for the organization and approves every member waiting on it.

```http
POST /v1/organizations/connector_requests/{directory_connector_id}/approve
anthropic-beta: ce-connectors-2026-09-16
```

Priya fills in the listing's `mcpd_` ID and calls it with an Admin API key that has the `write:connector_requests` scope. The endpoint belongs to the Connectors API, which is in beta and open to Claude Enterprise organizations only. Claude Platform (Claude Console) organizations and organizations with HIPAA readiness enabled cannot use it.